**Am I right that read access is enough to download Zoom recordings, not just list them?**

Yes. In the OAuth scopes reference of the Zoom plugin, a partner-built Claude plugin in anthropics/knowledge-work-plugins, the scope `recording:read` is described as covering both viewing and downloading recordings. A scope is a permission that the app requests during OAuth authorization.

Two other recording scopes are listed. `recording:write` is for deleting recordings, and `recording:master` gives full recording access. Without a suffix, each one applies only to the current user's data. The admin versions are `recording:read:admin`, `recording:write:admin` and `recording:master:admin`, and they apply to all users in the account. An app that only fetches the signed-in user's recordings would therefore request `recording:read`.